**Q: What's a sensible way to handle a failed join in the Zoom Video SDK for Web?**

The Video SDK for Web guide in the partner-built Zoom plugin for Claude wraps the awaited `client.join()` call in try/catch and switches on `error.type`. For each known type it logs a short label along with `error.reason`. In the default case, when the type matches none of them, it logs the whole error object.

```javascript
try {
  await client.join(topic, signature, userName, password);
} catch (error) {
  switch (error.type) {
    case 'INVALID_PARAMETERS':
      console.error('Invalid join parameters:', error.reason);
      break;
    case 'INVALID_OPERATION':
      console.error('Duplicate operation:', error.reason);
      break;
    case 'INTERNAL_ERROR':
      console.error('Service unavailable:', error.reason);
      break;
    default:
      console.error('Join failed:', error);
  }
}
```